An astronomy club's chat helper should keep answering even when the server declines to hold a member's conversation. Its maintainer would like to avoid writing that fallback by hand.

The Python SDK's helper for message threads, a beta Messages API feature that briefly stores conversations server-side, has a setting for it (`anthropic` 2.2.0 or later):

```python
thread = client.beta.messages.thread(
    model="claude-opus-5-6",
    max_tokens=16000,
    system="You help amateur astronomers plan observations.",
    unsupported_request_behavior="continue_unthreaded",
)
```

With `continue_unthreaded`, two situations make the helper send the current turn and every later one without the `thread` field. The first is a `thread_unsupported_request` error. The second involves a replay, where the helper resends the full conversation after a thread can't be continued: if the continue request right after that replay returns `thread_not_found` again, the API can't store this conversation. The setting does not cover `thread_fingerprint_mismatch`, which still reaches application code.